Wanting a tidy project, a freelance web developer has put everything for her Claude Code plugin into the one hidden folder, including the manifest and the folder of slash commands. She wonders whether that arrangement is allowed. It is not. The plugin-structure skill in Anthropic's claude-plugins-official repository sets two critical rules about location. The `plugin.json` manifest must be in the `.claude-plugin/` directory. All component directories, meaning commands, agents, skills and hooks, must be at the plugin root level and must not be nested inside `.claude-plugin/`. Her fix is to leave the manifest where it is and move the commands folder up one level:

```
plugin-name/
├── .claude-plugin/
│   └── plugin.json
└── commands/
```

The same placement applies to `agents/`, `skills/` and `hooks/` if she adds them later.